Redirects to another site are the second thing to check when `web_fetch` fails in self-hosted Claude Managed Agents. The first remedy, for a `url_not_in_prior_context` error, is to have your client send the URL in a user message. Should the fetch fail even after that, find out whether the page redirects to a different site. If it does, replace the original address with the final URL, the one where the redirect ends, and send that one.